**Passing large MCP results through Claude Code untruncated**

Some MCP tools return large outputs, a database schema being one example, that need to arrive whole. Claude Code 2.1.91 added a way to let such results through without being cut short, with an upper limit of 500K. The mechanism is a tool result persistence override expressed as this annotation:

```
_meta["anthropic/maxResultSizeChars"]
```